The `computer_toolset_20260801` toolset replaces `computer_20251124` for computer use with Claude Opus 5.6 on Amazon Bedrock. Claude Opus 5.5 and Claude Sonnet 5.5 accept the older tool there, but Claude Opus 5.6 answers it with a 400 error. Migrating from either model takes three edits: declare the toolset, drop the beta header that belonged to the earlier version, and update the agent loop that carries out Claude's actions. The toolset entry takes no name or display dimensions. In Python:

```python
tools = [{"type": "computer_toolset_20260801"}]
```